The pre-registered confirm is a set of fresh eval runs of the winning configuration, with criteria fixed in advance, and it supplies the headline number of an eval-driven Claude cost search. The selection round's number is not the headline. In a measured frontier-hard migration, the winner failed the confirm's stability clause, scoring 11, 6 and 11 of 20 across three runs. The honest verdict was that the cost cut was firm, mean quality was comparable within noise, and results were noisier than baseline.